One reply in a long Claude API chat arrives noticeably late because its request pushed the conversation past a token threshold and had to write a summary of older turns before answering. That is how threshold-triggered compaction works. The delay can be kept away from users by asking for the summary earlier, in a separate background request made while there is still space in the context. This alternative is the on-demand form of compaction, and it applies only where that form is offered.